I'm new to all this, and honestly I don't know how you decide what an AI agent should and shouldn't do on a finance team. I heard that the webinar "Claude for Financial Services: Putting agents to work" gets into that. True?

That is correct. Anthropic's on-demand webinar teaches how to scope an agent to a specific role on a team, and it names three parts of that job. One is choosing the first workflow for the agent to handle. Another is connecting the right tools and data. The third is setting the point where the agent hands work back to the person it is working for.